**Q: Equity analysts care about share prices, so I'd guess stock returns are one of the last things the S&P Global tear sheet would drop when it runs over a page. Am I right?**

A: It is the opposite. In the equity research template of the S&P Global tear-sheet skill (anthropics/financial-services), Stock Performance is marked "cut first". The skill judges it to have low analytical value for this audience and says to cut it before anything else. The template's parts are listed in priority order and trimmed from the bottom when constrained to one page, and Stock Performance comes ninth and last. When it is kept, it is a period return table with four rows: 1 Month, 3 Month, YTD and 1 Year.